As a first-order approximation, the Claude API task-time equation is good for ranking candidate changes and not for declaring a winner. It estimates a task's wall-clock time as calls × time to first token + output tokens ÷ output speed + everything else, which tells a developer what to try first. It cannot show effects such as a prefetch delaying the first token or a smaller model finishing later. Those appear only when the change is measured.